A textile designer saw one perfect swirl appear in a randomly generated sketch, refreshed the page, and could never get it back. Anthropic's algorithmic-art skill, in the anthropics/skills GitHub repository, guards against this by requiring seeded randomness, which it calls the Art Blocks pattern. A seed is a starting number for the random and noise functions, and the skill says to always use one for reproducibility.

The p5.js code it gives Claude is:

```javascript
// ALWAYS use a seed for reproducibility
let seed = 12345; // or hash from user input
randomSeed(seed);
noiseSeed(seed);
```

The seed can be a fixed number such as 12345 or a hash from user input. Both calls, `randomSeed(seed);` and `noiseSeed(seed);`, receive the same value. The skill's standard is that the same seed always produces identical output.